A QA tester needs something tiny to put behind a new tunnel, just to see a tool call come back. The `/create-docker-mcp-tunnel` command in the mcp-tunnels plugin supplies an optional sample MCP server, written only if the user chooses it. The file is `hello_server.py`:

```python
from mcp.server.fastmcp import FastMCP

mcp = FastMCP("hello-server", host="0.0.0.0", port=9000)


@mcp.tool()
def hello(name: str = "world") -> str:
    """Say hello to someone."""
    return f"Hello, {name}!"


if __name__ == "__main__":
    mcp.run(transport="streamable-http")
```

It imports `FastMCP` from `mcp.server.fastmcp`, listens on `0.0.0.0` port 9000, defines one tool named `hello`, and runs over the `streamable-http` transport. The Docker Compose service that runs it uses the `python:3.13-slim` image and installs the `mcp` package before launching the script:

```yaml
  hello-mcp:
    image: python:3.13-slim
    working_dir: /app
    volumes:
      - ./hello_server.py:/app/hello_server.py:ro
    command: sh -c "pip install --quiet mcp && python hello_server.py"
    restart: unless-stopped
```